Kofi, who heads a data analytics group, has spent a week trying to write the definitive inventory of AI techniques every analyst must master. The inventory keeps growing, and he still can't tell who is actually good at working with AI.

In the AI fluency ecosystem from Claude Academy's tutorial "Building AI-fluent organizations," skills are defined as someone's ability to complete complex tasks with AI. Skill shows up as task success, which is how often the task comes out right. There is no fixed list of skills. What stays fixed is the goal, which is that the task succeeds.

With that definition Kofi can stop extending the inventory. He can choose a complex task his analysts really do with AI, such as a quarterly analysis, and look at how often it comes out right.